**Q: I unpacked Anthropic's EFS Terraform module for Google Cloud. What config creates the buckets?**

For Enterprise Frontier Safeguards (EFS, beta) on Claude models on Google Cloud (Google managed), save this as `main.tf` next to the `module` folder. Include one `buckets` entry per region, meaning per endpoint group you use. Your organization ID is in the Claude Console's organization settings.

```hcl
module "anthropic_cms" {
  source           = "./module/cms-setup"
  project_id       = "BUCKET_PROJECT_ID"
  anthropic_org_id = "YOUR_ANTHROPIC_ORGANIZATION_ID"
  contents         = "records_transcripts_cases"

  buckets = {
    us = {
      name           = "YOUR_BUCKET_US"
      location       = "us-west3"
      endpoint_group = "us"
    }
  }
}

output "anthropic_enrollment" { value = module.anthropic_cms.enrollment }
```

Then create the buckets:

```bash
gcloud auth application-default login
terraform init
terraform plan -out=efs.plan
terraform apply efs.plan
```